# How to page through telemetry destinations on Google Cloud (Anthropic managed)

This how-to retrieves every telemetry destination of an organization through List Telemetry Destinations when Claude is accessed on Google Cloud (Anthropic managed). The endpoint returns results in pages linked by an opaque cursor, a string that you pass back unchanged.

**Step 1: request the first page.** Leave the `page` query parameter out. Authenticate with a gcloud access token:

```bash
curl https://claude.googleapis.com/v1/projects/$ANTHROPIC_GOOGLE_CLOUD_PROJECT/locations/global/claudeOrganization/invoke/v1/organizations/telemetry_destinations \
    -H 'anthropic-version: 2026-10-21' \
    -H "Authorization: Bearer $(gcloud auth application-default print-access-token)"
```

**Step 2: choose a page size.** Without `limit`, a page holds up to 20 destinations. Set `limit` to any whole number from 1 to 1,000 to change that. A larger value means fewer requests for an organization with many destinations.

**Step 3: read the response.** Collect the objects in `data`, which arrive newest first, and look at `next_page`. A string there means another page exists. A null means you have the last page.

**Step 4: follow the cursor.** Send the `next_page` string as `page`:

```bash
curl -G https://claude.googleapis.com/v1/projects/$ANTHROPIC_GOOGLE_CLOUD_PROJECT/locations/global/claudeOrganization/invoke/v1/organizations/telemetry_destinations \
    --data-urlencode "limit=100" \
    --data-urlencode "page=$NEXT_PAGE" \
    -H 'anthropic-version: 2026-10-21' \
    -H "Authorization: Bearer $(gcloud auth application-default print-access-token)"
```

Here `$NEXT_PAGE` holds the cursor from the previous response. Repeat steps 3 and 4 until `next_page` comes back null.